An administrator might ask how Claude Code is being used, or how the people in a Claude Enterprise organization use Claude. For the Enterprise question, the Analytics dashboard in claude.ai shows how people use Claude. To produce a report on either question from a program, the administrator turns to the Analytics APIs, which cover Claude Code use or Claude Enterprise use.